**Design note: prompt caching for a document-heavy chat tool**

**Context.** The tool runs multi-turn conversations on the Claude Messages API with automatic caching, in which a top-level `cache_control` field makes the API put the cache marker at the end of each request. Users sometimes attach dozens of documents to one message and often spend longer than five minutes reading a reply.

**Problem 1: large attachments.** The API's search for cached text reaches only the last 20 content blocks of a request. Every document is a block, and Claude's previous reply and the new question also count toward the 20. A message with 25 documents pushes the previous turn's cached text out of reach, and the API caches the entire request again.

**Decision 1.** When a request adds 20 or more blocks, we also put `cache_control` on Claude's previous reply, which gives the API another place to check from. If that reply holds 20 or more blocks by itself, such as a reply with many citations, the marker goes on the user's previous message instead.

**Problem 2: long pauses.** A five-minute cache often expires before these users respond.

**Decision 2.** We adopt the one-hour cache by adding `"ttl": "1h"`. In the Python SDK the top-level argument becomes:

```python
cache_control={"type": "ephemeral", "ttl": "1h"}
```

Writing to this cache costs twice as much as normal input. It saves money only if two or more later requests read the cached text, so the decision depends on conversations continuing for several turns.

**Interaction.** A one-hour marker has to come before any five-minute one. The extra marker from Decision 1 sits earlier in the request, so it must carry `"ttl": "1h"` as well.